Orchard managers use a Java app in which Claude looks up long pruning and grafting guides. The lookup currently returns its text through `BetaToolResultBlockParam.Content.ofString()`, and the developer wants each guide cached for the questions that follow.

The Java SDK's tool runner (beta) runs the tool and wraps its output in a `tool_result` block. Setting `cache_control`, the field that enables prompt caching, on that outer block isn't currently supported. The setting goes on an inner text block, so the tool switches from `ofString()` to `ofBlocks()` and returns a `BetaTextBlockParam` with `cacheControl` set.

```java
BetaRunnableTool searchDocuments = BetaRunnableTool.of(SearchDocuments.class, input -> {
    String largeResult = "..."; // the full guide
    return BetaToolResultBlockParam.Content.ofBlocks(List.of(
        BetaToolResultBlockParam.Content.Block.ofText(
            BetaTextBlockParam.builder()
                .text(largeResult)
                .cacheControl(BetaCacheControlEphemeral.builder().build())
                .build())));
});
```

`SearchDocuments` is the annotated class that describes the tool's input.